Beta features of the Claude API don't require a different client type in C#. The construction line is identical in a beta program and a non-beta one; what changes is the path taken on the client afterwards, together with the request types. Regular messages use `client.Messages`, while features behind an `anthropic-beta` header use `client.Beta.Messages`. In the Anthropic C# SDK, the type offering both paths is `AnthropicClient`, imported with `using Anthropic;`.

```csharp
using Anthropic;

AnthropicClient client = new();
// client.Messages.Create(...)       non-beta
// client.Beta.Messages.Create(...)  beta
```